# How to start an MCP server with the mcp-server-dev plugin

These steps use `mcp-server-dev`, a plugin of skills for building MCP servers, found in Anthropic's `anthropics/claude-plugins-official` repository on GitHub.

**Step 1. Trigger the entry skill.** There are two ways to do it. Ask Claude to "help me build an MCP server", and the entry skill, `build-mcp-server`, will trigger. Alternatively, invoke that skill directly:

```
/mcp-server-dev:build-mcp-server
```

**Step 2. Answer the skill's questions.** Before it recommends anything, `build-mcp-server` asks about four things:

- what you are connecting to
- who will use the server
- how big the action surface is
- whether you need in-chat UI

**Step 3. Receive a recommendation.** From your answers, the skill proposes one of four paths: a remote streamable-HTTP server, an MCP app (a server with interactive widgets in chat), an MCPB (a local stdio server packaged with its runtime), or a local stdio prototype. If your server wraps a cloud API, remote streamable-HTTP is the default recommendation.

**Step 4. Continue where the path leads.** Two of the paths stay inside `build-mcp-server`. The remote streamable-HTTP server is scaffolded inline, and so is the local stdio prototype, which comes with an MCPB upgrade note. The other two paths move to a different skill in the same plugin: an MCP app is handed off to `build-mcp-app`, and an MCPB is handed off to `build-mcpb`.